**Setting plugin options during a shell install**

A Claude Code plugin can declare configurable options under `userConfig`, and a shell install doesn't prompt you for them. To give them values at install time, append one `--config KEY=VALUE` flag for every option you want to set. For a plugin with an `api_url` option, that looks like this:

```shell
claude plugin install my-plugin@my-marketplace --config api_url=https://example.com
```

A second option needs a second flag. If the output still includes a line saying options are `not yet set`, some remain without values; that line is absent when every option is set.